Application Default Credentials are the Google Cloud credentials that the Anthropic SDK client uses when it calls Claude Models on Google Cloud (Google managed), the Claude offering within Google Cloud's Agent Platform. They belong to the identity making the calls. Setting them up might require one gcloud CLI command:

```bash
gcloud auth application-default login
```